A manufacturer runs a Claude Enterprise MCP tunnel for its maintenance scheduling tools on Docker Compose, with a first host and two added hosts. The stored certificate authority (CA) was lost, setup added a new one, and the first host's `mcp-proxy` log now shows `TLS certificate reloaded`. The operator considers the job done.

Two machines remain. When an install with added hosts switches to a CA that setup added, the new certificate must be copied to each added host. An added host uses its first host's CA, so don't run setup there: it can add a second CA to the tunnel and replace that host's certificate. Finish every copy before testing the tunnel with a tool call. A research preview tunnel in claude.ai must be on release 3.0.0 or later for these steps.